A Transcript, in Enterprise Frontier Safeguards (EFS) on Claude Platform, is a readable copy of prompts and responses. It is one of two things that a platform's connected bucket needs to be able to receive, the other being Safety Cases. A company offering EFS to its customers picks that bucket in step 3 of its setup. If it has no bucket capable of taking in both, the company gets no Safety Cases for any request that carries a user profile ID.